**PreToolUse in Carta Investors**

`PreToolUse` is a hook included in Carta Investors, a plugin on the Claude marketplace whose write-capable skills query and update investor data via the Carta MCP server. The hook runs before a tool call. It ships alongside the plugin's skills, such as `carta-audit` and `carta-co-investors`, and the `/portco-financials-and-kpis-review` command.